Two `gateway` blocks in one values file leave only the second in effect on a Helm install of the Claude Enterprise MCP tunnel stack, and Helm gives no sign that the first was ignored. The same holds for any repeated key in `values.yaml`, so keys must not be duplicated. An operator who wants the chart's full list of values can print it by passing the chart address to `helm show values`.